The 404 Not Found status in the Claude Compliance API usually means that a named resource was deleted or never existed, but it does not always prove that content is gone. Four cases mean something else: a message that reads only `Not found`, the message `Local sessions are not available.`, a 404 from the messages endpoint of a remote (cloud) session in `pending` state, and a 404 for a file or project in the new projects experience. Check for these four before recording a resource as deleted.